`client.organization.service_accounts.workspaces.remove(workspace_id, *, service_account_id)` in the Anthropic Python SDK removes a workspace from a service account. The method sends DELETE /v1/organizations/service_accounts/{service_account_id}/workspaces/{workspace_id} and returns a `WorkspaceRemoveResponse`. Its signature makes `workspace_id` the positional argument and `service_account_id` keyword-only, which is the reverse of their order in the URL path. Below, `client` is the SDK client.

```python
result = client.organization.service_accounts.workspaces.remove(
    workspace_id,
    service_account_id=service_account_id,
)
```